The mid-conversation change test that Anthropic ran sent each change in two forms, one that invalidates the prompt cache and one that keeps it. It used the Messages API and three models: Claude Fable 5.1, Claude Opus 5.5 and Claude Sonnet 5.5. The cached conversation was about 100,000 tokens long and held the model's first reply together with its thinking. System prompt edits were set against mid-conversation system messages, and top-level `effort` changes against effort changed in a message.